**I'm browsing Anthropic's cwc-workshops repo and found a file called known-noise.md under memory-seed. What is it for?**

That file belongs to the "Ship Your First Managed Agent" workshop sample in the GitHub repository anthropics/cwc-workshops, at `ship-your-first-managed-agent/memory-seed/known-noise.md`. It is sample seed content for the workshop's SRE agent, which investigates incidents on a fictional e-commerce stack. The file lists log entries that seem worrying but do not explain any incident. Its opening line puts it this way: "Things that look alarming in the log and are not the cause of anything". Part 3 of the workshop adds memory stores, which hold team history and the agent's own notebook. The repository labels the workshop a sample that is not maintained and does not accept contributions.